**I'm mapping data flows. What goes to Anthropic in a Managed Agents cloud environment compared with a sandbox I host?**

Four categories reach Anthropic under either environment type in Claude Managed Agents (beta): the conversation history, tool results, skills, and memory stores.

The difference is the sandbox itself, meaning the isolated workspace where the agent runs commands and works on files. In a cloud environment Anthropic runs it, so the sandbox's files and state also reach Anthropic. In a self-hosted sandbox, its files and processes stay on your worker, the program you run to execute bash and file tool calls. Any content that a tool returns as its result is still sent to Anthropic, because tool results are on both lists.